**Bundled scripts: benefits and a caveat**

Bundled scripts, the executable files in a Claude skill's `scripts/` directory, have three benefits in the account of the skill-creator guide (plugin-dev plugin, anthropics/claude-plugins-official). They are token efficient, they are deterministic, and they may be executed without being loaded into context. The guide attaches a note to this list: Claude may still need to read a script in order to patch it or to make environment-specific adjustments.